**Q: I set a credentials file to mask mode in srt on Windows and expected my tool to still be able to open it, but the read just fails. Did I configure it wrong?**

The read fails by design. On Windows (alpha), Anthropic Sandbox Runtime (srt) gives every `credentials.files` entry the same DENY ACE (access control entry) that `filesystem.denyRead` uses, whether the entry has `mode: "deny"` or `mode: "mask"`. Windows isolation in srt rests on NTFS ACLs, and an ACL cannot redirect a read. A masked file is therefore unreadable inside the sandbox on Windows, which is also how a masked file behaves on macOS.